Luis looks after one collection of Claude add-ons, the one that his design department uses. His weekly check pulls everything in the company and then discards whatever belongs to other collections.

The List Plugins endpoint of the Claude API, `GET /v1/organizations/plugins`, can narrow the list on its own. The optional `marketplace_id` query parameter returns only the Plugins in one plugin marketplace. Its value is the marketplace's ID, which begins with the prefix `marketplace_`:

```bash
curl 'https://api.anthropic.com/v1/organizations/plugins?marketplace_id=marketplace_01HxQ3v9KpZ2mTn8RwLc4Ys7' \
    -H 'anthropic-version: 2026-10-21' \
    -H "Authorization: Bearer $ANTHROPIC_API_KEY"
```

Luis can find the ID in the `marketplace_id` field of a listed Plugin from that marketplace. His company must be a Claude Enterprise organization, because the Plugins API is not available to Claude Platform (Claude Console) organizations or to organizations with HIPAA readiness enabled.